A private equity partner wants to see how AI agents would divide the review of a target company before his investment committee meets.

Anthropic's financial services guide to building autonomous AI agents offers an example due diligence workflow using Model Context Protocol (MCP), Anthropic's open framework for connecting agents to external tools, applications and data sources. It has four agents:

- The Market Analysis Agent connects to a FactSet MCP server to gather sector trends and comparable transactions.
- The Financial Modeling Agent accesses internal data warehouses through enterprise MCP servers to build valuation models.
- The Risk Assessment Agent queries compliance databases and regulatory feeds to identify potential issues.
- The Synthesis Agent aggregates insights from all the specialists to generate investment committee materials.

Each of the first three contributes specific expertise, and the fourth produces the documents that the partner would bring to the committee.